A support team lead knows her company collects huge amounts of system data, yet every time customers report slowness she has to wait for a specialist to pull the numbers. Anthropic's Grafana case study described this as the problem behind Grafana Assistant, the Claude-powered assistant from Grafana Labs. Observability means processing millions of daily data points that need analysis and understanding. Traditional approaches required deep technical expertise to write queries, create dashboards and navigate complex workflows, and that expertise barrier often kept valuable insights away from the teams that needed them most. Grafana Assistant addresses the barrier by accepting natural language, so that people at all experience levels can work with the data through conversation.